**Signaling that work on an MCP SDK issue can begin**

Once an issue in a Model Context Protocol (MCP) SDK repository contains sufficient detail for a developer to begin, its status label should say so. The SDK tier rules give each issue a single status from a set of five names that read the same in all SDK repositories. A contributor looking for issues that are described well enough to start on should therefore look for the label `ready for work`.